Adspirer Analytics is the connector included in Adspirer Marketing Analytics, a Claude marketplace plugin made by Adspirer. The connector connects to `mcp.adspirer.com`. The plugin that contains it offers read-only marketing and advertising analytics from Claude through Adspirer's hosted Analytics MCP (Model Context Protocol) server, and it also includes skills, slash commands and an agent.